Elena advises several startups, among them a used-bike marketplace and a tool for software developers. Each founder asks her what a single guiding number might look like for that kind of business.

The metrics-review skill, in the Product Management plugin from Anthropic's GitHub repository anthropics/knowledge-work-plugins, lists examples of a North Star metric, the single metric that best captures the core value a product delivers to users. The examples are given by product type:

- Collaboration tool: weekly active teams with 3+ members contributing
- Marketplace: weekly transactions completed
- SaaS platform: weekly active users completing the core workflow
- Content platform: weekly engaged reading/viewing time
- Developer tool: weekly deployments using the tool

All five are measured weekly. For the bike marketplace, the matching example is weekly transactions completed. For the developer product, it is weekly deployments using the tool.